An advisor asked that one thinly traded position be left out of the calculations for a client review, and now she wants the prep document to show plainly what the totals cover. Anthropic's Claude for Financial Advisors plugin handles this in the `/pre-meeting` template, on the Data Note line labeled "Figures computed on".

The line gives the dollar total and what it excludes. Any position that was proxied (represented by a stand-in) or left out at the advisor's direction is named, with its value. Her excluded position therefore appears there by name and amount. The template draws one boundary: an account outside the confirmed set of accounts is not an exclusion and is never named on this line. When nothing was excluded at all, the whole line is omitted.